The general counsel of a growing logistics firm suspects that signed deals keep departing from her team's standard positions, and nobody has time to check regularly.

The commercial-legal plugin in Anthropic's Claude for Legal includes three agents that run on a schedule rather than from a typed command. The renewal-watcher agent makes a weekly sweep of the renewal register. The deal-debrief agent surfaces, also weekly, signed agreements that contain deviations. The playbook-monitor agent proposes updates to the playbook, the team's set of contract positions, when a clause has drifted.

What playbook-monitor produces is a proposal. To deal with the pending ones, she runs:

```
/commercial-legal:review-proposals
```

That command lets her review and approve pending playbook update proposals.